**Q: I keep seeing `Blocked by auto mode` in Claude Code for commands I'm happy to run. What's the shortcut to let one through?**

Press Ctrl+X Y. That's the default for the keybinding action `permissionPrompt:allowBlocked`, which allows the command displayed in a `Blocked by auto mode` prompt. It requires Claude Code v2.1.345 or later.

Check the options on the prompt before you press it. If the prompt offers `always allow` or `allow for this session`, this shortcut picks that option, so the approval goes beyond a single run. For the `allow once` option, use Ctrl+X O (`permissionPrompt:allowBlockedOnce`).

You can rebind `permissionPrompt:allowBlocked` in `~/.claude/keybindings.json` under the `PermissionPrompt` context, with Ctrl or Alt on the first key.